A sales lead at a software vendor tells the marketing team the goal is "more leads," and people immediately start debating which ads to buy. A junior marketer suspects they are starting in the wrong place.

The campaign-plan skill in Anthropic's Marketing plugin says every campaign should be built on a five-part framework: Objective, Audience, Message, Channel, and Measure. Objective comes first, with the instruction to define what success looks like before planning anything else. Channel is fourth on the list.

The skill says good objectives are SMART: Specific, Measurable, Achievable, Relevant, and Time-bound. Its example reads: "Generate 200 marketing qualified leads from mid-market SaaS companies in North America within 6 weeks of campaign launch." That sentence names a number, an audience, a region, and a deadline. The junior marketer can rewrite "more leads" in the same form before the team picks channels.